How a trial is structured, why that structure was chosen, why the dose was picked and when the trial ends are four questions that Anthropic's clinical-trial-protocol skill (anthropics/healthcare) answers in numbered subsections. They are 4.1 Overall Design (50 lines), 4.2 Scientific Rationale for Study Design (50 lines), 4.3 Justification for Dose (30 lines) and 4.4 End of Study Definition (20 lines). Added up, they make the roughly 150-line Study Design section that Claude writes in Step 2.